**Picking up after closing the Connect storage dialog**

Closing the **Connect storage** dialog box while a customer runs their setup leaves the test still to do. Until that test passes, the Claude Console won't let you select the customer's bucket for a workspace. To continue with an Enterprise Frontier Safeguards (EFS) bucket on Claude Platform in that state, find the bucket and click the control beside it, **Finish setup**, followed by **Test setup**.